**New to this. Can the Claude apps gateway show people a message when they log in, like who to contact for access?**

It can. Add the optional `login_notice` key at the top level of `gateway.yaml` and set it to your text, which can be up to 500 characters long:

```yaml
login_notice: This gateway is for Example Corp staff. For access questions, email it-help@example.com.
```

Keep in mind who sees it. The notice is displayed before sign-in, so anyone able to reach the gateway can read it, whether or not they have an account. The feature requires Claude Code v2.1.319 or later on every gateway replica, and on the developer's machine for the terminal sign-in screen.